The Marketing plugin, listed in the Claude plugin marketplace at claude.com, is a plugin for creating content, planning campaigns and analyzing performance across marketing channels. Its coverage falls into five areas: content creation, campaign planning, brand voice management, competitive analysis and performance reporting. The listing also describes it as a way to keep brand voice consistent, track competitors and report on what is working.